The prior-auth-review-skill in Anthropic's anthropics/healthcare repository closes a prior authorization (PA) review with a concise completion message. That summary lists the request details (ID, member, service and decision outcome), the authorization number and validity dates if the request was approved, the files generated, and next steps based on the decision type. The user is then offered three options: view the decision letter, start a new PA review or exit.